Priya is reviewing her team's new sign-in flow and notices that developers type a code of only eight characters into a web page. She wonders whether someone could guess a colleague's code by trying combinations.

The flow belongs to Claude apps gateway, the service an organization deploys between developers' Claude Code CLIs and its model providers. During sign-in, a developer enters a `user_code` on the gateway's `/device` verification page. That code is 8 characters long, and each character comes from a 20-character alphabet. This gives 20⁸ possibilities, or about 2.56×10¹⁰ combinations. The code also expires after 10 minutes, so a guesser has only that window to find a match. The size of the code space and the short lifetime make it resistant to brute-force guessing, and the gateway adds per-IP rate limits on its device-grant endpoints.